**Q: I've edited web copy for years and always strike "click here" links. Is Anthropic's brand-review skill on my side?**

It is. Among the formatting conventions in the style guide enforcement of the Marketing plugin's brand-review skill, link text is to be always descriptive rather than "click here".

Five other conventions appear alongside it. Heading hierarchy covers when to use H1, H2 and H3. Bold is for emphasis, and italic is for titles or terms. The list also includes image alt text requirements, code formatting for technical brands, and the usage of callout or highlight boxes.